**The side-by-side baseline under a small budget**

The side-by-side baseline is the current setup, run among the candidates in every pass of a measured Claude API latency search. A small measuring budget never removes it; the slice of eval tasks shrinks instead. Such a budget also determines where the search begins, namely with whatever makes later runs cheaper. Caching is the example, in workloads where input tokens dominate the cost of a run.